**Launch checklist for a Claude Compliance API integration**

Work through these items before a job that calls `/v1/compliance/*` goes into production. They assume an organization that authenticates with a key in the `x-api-key` header against `https://api.anthropic.com`.

**Headers**

- [ ] Each request carries `anthropic-version`. The header is required on all Compliance API calls.
- [ ] Its value is an available API version, such as `2026-10-21`. A blank value, or one that isn't an available version, draws a 400 `invalid_request_error` from every endpoint.
- [ ] No code path drops the header. A missing header is handled unevenly: certain endpoints reject the call with a 400 `invalid_request_error`, and the others run it as version `2023-06-01`. One passing call without the header therefore proves nothing about the other endpoints.

**Credentials**

- [ ] The job holds a Compliance Access Key with the relevant scope if it touches content. That covers reading chat content, files, and project attachments; deleting chats, files, and projects on demand; and listing sessions in Claude apps and agents such as Cowork and Claude Code or fetching their transcripts. An Admin API key doesn't cover these operations.
- [ ] The organization is Claude Enterprise if content is in scope, because the content endpoints serve Claude Enterprise data only.

**Downstream design**

These items apply when events flow to security tooling such as a SIEM (security information and event management system).

- [ ] A feed-consumption pattern has been chosen for the Activity Feed.
- [ ] There is a plan for correlating events in the SIEM.
- [ ] The retention approach has been decided.
- [ ] Someone has decided whether changes on the Security posture page should be sent along too, since the Compliance API can deliver those to a SIEM and other security tools.